The idea of reaching compliance analysts directly came to Parcha from its internal engineering work. Selling to institutions through its enterprise solution meant long sales cycles, deep integrations and a custom implementation every time. Anthropic's case study recounts that the team saw that customer-facing compliance workflows could run on the same agentic framework it had begun using for its own engineering workflows, the Claude Agent SDK.